**Q: The best issues memo I have is from the acquisition we're negotiating right now. That's fine as the sample for the corporate-legal plugin's M&A setup, isn't it?**

It isn't what the interview asks for. The M&A module of the cold-start interview in Anthropic's corporate-legal plugin (claude-for-legal repository) requests one prior deal's issues memo from "a closed deal, nothing live." That memo is one of two seed documents, meaning samples that teach the plugin your house approach. The other is your standard diligence request list, the one you use on the buy side or expect to see on the sell side.

Both feed /diligence-issue-extraction. That skill reuses your section structure, severity scheme and finding template on every future deal instead of a generic template.